**A placeholder that stays a placeholder in the tunnel client config**

Some sample values in the Docker Compose configs for a Claude Enterprise MCP tunnel are meant to be replaced, such as the `docs` and `search` routes. `${TUNNEL_ID}` is not one of them. The real ID goes in the `.env` file, and the Compose file passes `TUNNEL_ID` to the `tunnel-client` service as an environment variable. Keep `tunnel_id: ${TUNNEL_ID}` unchanged under `relay` in `config/tunnel-client.yaml`. Next to it, `token_file: /etc/tunnel-client/connect-token` tells the client where to find its connect token.